A training coordinator at a publishing house is planning a workshop and wants to know what kinds of artifacts staff create with Claude on a typical day.

Get Artifact Activity, an endpoint of the Claude platform's beta organization Analytics API, gives her that view:

```
GET /v1/organizations/analytics/artifacts
```

It returns artifact-creation activity for a given day, broken out by MIME type, the label that identifies a content format, such as `text/html`. There are 8 canonical MIME type values, including `other`, and each is crossed with shared versus private, so the response is the full set of non-empty buckets and not a ranked or paginated list.

The date she picks matters. Claude Code and Cowork artifacts report under `text/html` and are counted from 2026-08-17 onward, while earlier days contain claude.ai chat artifacts only.